"Allow a quality drop" is the non-default quality setting in the `/claude-api latency-optimize` workflow. Besides changes that hold their score on the project's eval (its quality test), it also keeps faster changes that score lower, as a smaller model or a lower effort level might. Each change is reported with its score and its time next to those of today's setup. The developer then picks what to apply to the Claude application.